**Q: Do files go straight from my device to the connected app when Claude sends them, or does Anthropic keep a copy?**

They don't go directly. With file transfers through connectors, a beta feature, files pass through Anthropic's servers, and Anthropic keeps a temporary encrypted copy of the files you send.

Anthropic may also keep a temporary copy of some images and videos for safety scanning. Deleting your Claude chat or session doesn't delete that scanning copy. It's typically deleted within two weeks, unless Anthropic needs to keep it longer for safety or legal reasons.